**Enterprise Admin Console sign-in for Claude Code**

Enterprise Admin Console sign-in is a Claude Code login route that is available if an Owner turned it on for the organization's provider or gateway. The user runs this command in the shell and then selects the organization in the browser:

```bash
claude auth login
```

Success is confirmed by the message `Signed in to the organization` in the terminal. This route also has a Claude Code version requirement to check beforehand.